**I can't find the headers fields anywhere in Claude's Add custom connector dialog. It shows Authentication choices, and I picked No sign-in. Where did they go?**

In a dialog with Sign-in or Authentication choices, the location depends on what you picked. With **API key** chosen, you enter the key, choose the header Claude sends it in, and add any others under **Additional headers**. With another option chosen, headers go under **Request headers**. If neither is visible, open **Advanced**.

One exception may explain your case: if **API key** is one of the choices, choosing **No sign-in** hides the headers. To send a key to your Model Context Protocol (MCP) server from that dialog, choose **API key**.